The Merch Maker plugin, listed on the Claude marketplace for designing custom merch in the chat, lets users work on the design options it has prepared in three steps. Users pick the options they like, refine them by describing changes in plain words, and save them to a collection. The options being picked from are designs that Merch Maker has placed on real products, each with a price.